**Primer for on-call staff: what the alert emails from self-hosted Claude Managed Agents mean**

If your address is on the alert list for a self-hosted Claude Managed Agents server, mail from it comes from a feature called risk detection. Two events produce a message. One is a daily check turning up new high-risk sessions. The other is risk detection pausing an agent. The server hands these messages to an SMTP server that your own team connected.

**Who else got the message?** Everyone in the `recipients` list of the server's `mail` settings. Each email is addressed to the whole list, and the addresses are visible to all recipients, so the header of an alert shows you who else received it.

**Why did a test email arrive before any real alert?** Testing comes ahead of activation. Operators first upgrade every server to a release that includes risk detection, then configure email a single time on the server, then send test messages, and only after that turn on risk detection for the agents. A test message during a rollout means that the third stage has been reached.

**How do operators know mail works?** They use two separate checks. The first is the `check-mail` subcommand of the server binary, repeated once for every recipient's address:

```bash
cma-server check-mail -config /etc/cma-server/config.yaml -to user@example.com
```

Its output tells them whether the SMTP server accepted the email. The second is this line in the startup log, which shows that the servers are running with the mail settings:

```text
risk detection digest email: on
```